Approximately 19,000 emails from hundreds of utility companies were processed in a single agent's first production month at Freedom Forever, a residential solar installer. Messages are sorted into categories that include inspection communications, receipt confirmations, payment requirements and correction requests, after which the system pulls out relevant data and acts on it. Anthropic's case study identifies this as the permit email processing agent, built on Claude Agent SDK and the highest-volume agent that the company has deployed.